**Is there a way to shrink the terminal in Claude Desktop's Code tab without closing it? I like to keep an eye on it.**

Click **Minimize** in the pane's header and it stays visible at a small size. This works for the Terminal, the Browser, the iOS Simulator, and a side chat. To return to full size, click **Expand** in the minimized pane's header; the close button next to **Expand** closes the pane instead. If you can't find **Minimize**, check your version: it needs Claude Desktop v4.0.0 or later, or v5.11492.0 or later if you use a third-party provider. The Browser pane has no **Minimize** button in a cloud session.